**Q: We hooked an MCP server up to our Claude Managed Agents agent. My PHP approval check looks only at `agent.tool_use`. Is that enough?**

No. Built-in tool calls arrive as `agent.tool_use` events (with the tool's name in `$event->name`), but MCP tool calls arrive under their own type, `agent.mcp_tool_use`. Either kind can pause for your approval, so a check on the first type alone misses paused MCP calls.

Test for both types, then look at the evaluated permission, where `'ask'` means the call is waiting for your decision:

```php
if (in_array($event->type, ['agent.tool_use', 'agent.mcp_tool_use'], true) && $event->evaluatedPermission === 'ask') {
    // send a tool confirmation: 'allow' or 'deny'
}
```

Put this inside the `foreach` over the session's event stream in the PHP SDK, and reply through `$client->beta->sessions->events->send()`.